`device_authorization` and `device_verify`, the per-address sign-in limits under `rate_limits:` in the Claude apps gateway config, can both be set to 1,000 per 600 seconds for a large rollout:

```yaml
rate_limits:
  device_authorization: { max: 1000, window_seconds: 600 }
  device_verify: { max: 1000, window_seconds: 600 }
```

These values fit 10,000 developers behind 4 egress addresses who sign in evenly over an hour. Each address carries 2,500 developers, about 420 of whom sign in per 10 minutes; doubling and rounding up gives 1,000.